**Reference card: the tools of the Polar Analytics plugin for Claude**

*What it is.* Polar Analytics appears among the plugins in the Claude marketplace under the line "Bring all your data in one place & connect it to Claude." It is aimed at commerce brands, and Polar describes itself as "the trusted data layer for commerce brands."

*What it is for.* According to the listing, the plugin turns Claude into a data analyst. The example topics are ROAS (return on ad spend), CAC (customer acquisition cost), top-performing SKUs (stock keeping units, the identifiers of individual products), profit margins and more. Polar says that the answers rest on consistent, reconciled data instead of raw API pulls.

*What it provides.* The plugin has 11 tools. Sorted by the verb that begins each name, they fall into four groups:

| Prefix | Count | Tools |
|---|---|---|
| `get_` | 6 | `get_context`, `get_dashboard_details`, `get_dimension_values`, `get_view_details`, `get_metrics`, `get_custom_dimension_details` |
| `list_` | 2 | `list_dashboards`, `list_dimensions` |
| `generate_` | 2 | `generate_report`, `generate_app_report_link` |
| `rate_` | 1 | `rate_report` |

The nouns in the names give a second way to remember the set. Two tools mention dashboards (`list_dashboards`, `get_dashboard_details`), three mention dimensions (`list_dimensions`, `get_dimension_values`, `get_custom_dimension_details`), and three mention reports (`generate_report`, `generate_app_report_link`, `rate_report`). The remaining three are `get_context`, `get_view_details` and `get_metrics`.